Configuration for a bike-share maintenance assistant is generated from templates, and its developer is adding a template for the second model that the agent asks for direction mid-task. She has left blank slots for a display name, a description and a tool list, and wonders which are required.

None of those slots exist. In Claude Managed Agents (beta), this second model is called the advisor, and an enabled advisor has exactly two fields, `type` and `model`. Its full shape is `{"type": "enabled", "model": "<model id>"}`. The object sits under the `advisor` key of the agent's `multiagent` block, so the finished template renders like this:

```json
{
  "multiagent": {
    "type": "multiagent_20261001",
    "advisor": {"type": "enabled", "model": "claude-opus-5-6"}
  }
}
```

The model ID is the only value her template needs to vary. The outer `type` belongs to the `multiagent` block, and the inner `type` belongs to the advisor.